**Decision guide: what a Claude for Manufacturing skill may say about a dashboard run**

The Claude for Manufacturing plugin publishes two live dashboards per site to the Claude artifact store. Its `live-dashboard.md` ties the wording of each run's report to what happened in that run.

**Did the publish call return a URL in this same run?**

*If yes,* the skill may say "updated," and the line names both the dashboard and the URL:

> *Updated **Fairview: Operations Command Center** — `<url>`. Private to you until you share it.*

An intention to publish, an attempted publish or yesterday's successful update does not qualify. The file's reasoning is that a plant person who reads "updated" stops checking, so the word has to be true every time it is printed.

*If the publish tools are missing from the session, or a call failed,* the rule is "fall back, never stall." The run still completes the old way, with the page in the conversation, its placement line and one plain sentence saying the dashboard was not updated. The skill gives the reason in a few words: tools not available, the publish was refused, or the record write failed. On such a run it never says "updated," "published," "scheduled" or "shared." It also never offers to publish "later" or "once X is confirmed," because that would promise a run nobody has scheduled.

**Does the report mention who can see the dashboard?**

The dashboard stays private until the user shares it, and sharing is done by the user in claude.ai. No skill shares a dashboard and no skill says that it is shared. The phrases "shared with the team," "posted," "published to the plant" and "scheduled" are ruled out.